If your organization is managed in claude.ai rather than in the Claude Console, it is a Claude Enterprise organization, and one type of credential serves its management APIs. Calls to the Admin API use it, calls to the Compliance API use it, and so do calls to each other API named on the Enterprise Admin API key scopes page. That credential is the Enterprise Admin API key, whose reach is whatever its scopes allow.